**On-call handover: the `retries_exhausted` alert**

*Service:* document pipeline on Claude Managed Agents (beta), with dynamic workflows enabled so the agent can start runs over many files.

**What the alert means.** It fires on `session.status_idle` with stop reason `retries_exhausted`: the agent hit an error and gave up. Do not close the job as complete.

**Background you need.** After a run ends, the server gives the agent an ending notice, and the agent takes a turn on it. You cannot search the logs for the notice, because it is not an event. Only the events of the agent's turn show up. The one idle that confirms the notice was read carries `stop_reason` `end_turn`, which the session withholds until then. `retries_exhausted` confirms nothing about it, and neither do `requires_action` or `budget_reached`. The agent may have given up before reading a notice or after, and this idle looks the same either way.

**What to do.**

1. Leave the session alone and watch its status.
2. If it goes back to `running` without input from us, the agent is taking its turn on a notice. Wait for the next idle and judge that one.
3. If it stays idle, record a failed agent turn and choose one of two recoveries:
   - Send a `user.message` so the agent can carry on.
   - Read each run's result from its `workflow_run.status_ended` event.

The first recovery looks like this in the Python SDK:

```python
client.beta.sessions.events.send(
    session.id,
    events=[{"type": "user.message",
             "content": [{"type": "text", "text": "Please continue."}]}],
)
```